**Can a result still be thrown out at the very last re-run of a Claude API latency search? And what if nothing was tied with it?**

Yes, it can. The final re-run of a measured latency search is a real test. A result loses its place there if it fails the quality bar, or if it fails the limit on the second wait (a second latency measure you agreed to keep within a limit, alongside the one being shortened).

The replacement is the next configuration in that result's tied set, or the next eligible configuration, which covers your no-ties case. Eligible means it clears the bar, holds any second-wait limit and sits within the cost limit. The replacement must then be re-run itself.